**Q: I'm doing the claude.ai side of Inference hooks today, and a teammate builds the server next week. Can she look up the signing secret when she needs it?**

She can't, so capture it yourself today. In Claude Enterprise Inference hooks, the webhook signing secret is generated the first time you save the endpoint, and it's shown a single time. Copy it and store it securely before you click **Next**. Nobody can retrieve it afterward, and the only remedy for a lost secret is rotating it.

Your teammate needs it because the AI security server, which returns the allow or deny verdicts, uses the secret to verify the signature on each incoming request. The connection test is one of those signed requests.